Most of the customers at Priya's bicycle repair business find her through Google, so that is where nearly all of her advertising money goes. Before trying a plugin that spans several ad platforms, she asks what it can actually do on the one she depends on.

Adspirer Ads Agent, a plugin in the Claude marketplace, lists its Google Ads coverage as including four things: search campaigns, Performance Max, asset management and ad extensions. Priya can work with these in natural language, since the plugin's tools are accessible conversationally. The Adspirer listing shows a Performance Max request written that way: "Create a Google Performance Max campaign for luxury watches targeting New York with a $50/day budget". She would write her own request with her repair service, her city and her daily amount.